`agent_toolset_20260401` is the built-in toolset of Claude Managed Agents. Listed on its own in an agent's `tools` array, it provides 8 tools set to `always_allow`: `bash`, `read`, `write`, `edit`, `glob`, `grep`, `web_fetch` and `web_search`. A `default_config` and per-tool `configs` entries change that behavior. This example gates `bash` behind approval:

```json
{"type": "agent_toolset_20260401",
 "default_config": {"permission_policy": {"type": "always_allow"}},
 "configs": [{"name": "bash", "permission_policy": {"type": "always_ask"}}]}
```

A tool can also be disabled, as in `configs:[{"name":"web_fetch","enabled":false}]`.